**Optional headers of Add Session Resource**

Add Session Resource (`POST /v1/sessions/{session_id}/resources`), the beta Claude API endpoint that adds a file to a Managed Agents session, lists three request headers, and each one is marked optional:

- `anthropic-version` is a string.
- `anthropic-beta` is an array of `AnthropicBeta` values.
- `anthropic-workspace-id` is a string.

Only `anthropic-beta` has an array type. The example call for Claude Platform on AWS sends all three, while the api.anthropic.com example leaves out `anthropic-workspace-id`.